During a coding workshop, several attendees share one Anthropic workspace. The first person sets up a finance chat demo without trouble. The second gets a 409 when creating the cloud environment.

This is a name collision. In the copilot-kit-ag-ui quickstart (anthropics/claude-quickstarts), `ant apply` creates the environment, the container for the Claude Managed Agent, from `environments/financial-assistant.yaml`. A 409 on the environment means that one named `quickstart-copilot-kit-financial-assistant-env` already exists in the workspace.

The fix is to open `environments/financial-assistant.yaml` and change the value of `name` to one that is not taken. The attendee then provisions again from the quickstart directory:

```sh
ant apply --yes agents environments
```